**I was told any change to `tools` kills preserved thinking. So how can appending a tool mid-conversation ever be safe?**

That rule is slightly too broad. Preserved thinking on the Claude API (models such as Claude Fable 5.2) compares a prefix, meaning the `system` prompt, tools and earlier messages, against what each `thinking` block's signature recorded. A deferred tool that nothing has referenced yet sits outside that compared prefix. Appending a tool with `defer_loading: true` therefore leaves earlier reasoning valid.

The warning you heard does apply to regular tools: never append a non-deferred tool to `tools` once the conversation is running. To make a newly appended deferred tool known to the model, announce it with a `tool_addition` block in an appended `role: "system"` message (beta `mid-conversation-tool-changes-2026-07-01`).